**Applying blocked internet access: new versus running Claude Managed Agents installs**

Whether the sandboxes are already installed decides how you put `egress.mode: closed` into effect for self-hosted Claude Managed Agents on Kubernetes. If they aren't, the ordinary install of the sandboxes chart picks the mode up from your edited `cma-values.yaml`.

A running install takes two actions in order. First remove the sandbox pods of earlier sessions, having let active sessions end and copied out needed `/workspace` files, which are deleted for good. Second, from the top directory of the extracted release archive, run `helm upgrade cma kubernetes/chart --namespace cma -f cma-values.yaml --wait`.